**Resumable Messages: the fourteen model IDs**

Resumable Messages, the Claude Platform beta with header `resumption-2026-10-08`, supports these models:

- Opus: `claude-opus-5-6`, `claude-opus-5-5`, `claude-opus-5`, `claude-opus-4-8`
- Sonnet: `claude-sonnet-5-6`, `claude-sonnet-5-5`, `claude-sonnet-5`
- Fable: `claude-fable-5-2`, `claude-fable-5-1`, `claude-fable-5`
- Mythos: `claude-mythos-5-2`, `claude-mythos-5-1`, `claude-mythos-5`
- Haiku: `claude-haiku-5-5`

A request to any of the fourteen can enable the feature, so that a turn which pauses can be continued with its token.